A contractor's engagement with an engineering consultancy ends on Friday. Beatriz, who handles offboarding, plans to take him off the company's Claude roster and needs to note what that does to his Slack chats with Claude and the daily reminder he set up there.

In Claude Tag, the product that runs Claude in Slack, removing a member from the Claude organization ends access and deletes nothing. He loses access within minutes, and Claude stops responding to him. Routines (scheduled and run-once tasks) that he set up in one-to-one direct messages are turned off, which covers his reminder.

His account link, which connects his Slack account to his Claude account, stays. So do his direct-message conversations and the notes Claude kept for them. All three remain until the Slack workspace is disconnected from Claude Tag, which is an Owner's action.